**Q: Our dashboard prints the advisor's advice as text. If I point just the advisor at Claude Fable 5.2, does anything else need attention?**

The pairing itself will work. In the advisor tool (beta), you can leave the executor, the model that handles the request, as it is and set only the advisor's `model` to `claude-fable-5-2`. Every executor model accepts that advisor.

Your dashboard is the part to look at. A Claude Fable 5.2 advisor returns its advice encrypted, so any code that reads the advice text, such as your display logic, has to account for an encrypted result before you switch. Also remember that changing the advisor's `model` is an edit to `tools`, so it's best made in new conversations.